The REST `join_url`, Zoom's meeting link, is the subject of one of two common mistakes listed in the meeting-links guide of the partner-built Zoom plugin for Claude. The mistake, in the guide's words, is "Treating REST `join_url` as a way to join via SDK." The SDK in question is the Zoom Meeting SDK, used to embed a meeting inside an app. The guide keeps the link for sending users to the Zoom client or Zoom web client.